**"Case review by" doesn't say My organization after I set up our EFS bucket in the Console. Now what?**

Open the workspace on the **Data retention** page and click **Save** again, even if you've changed nothing. If you can't save, or the field still doesn't read **My organization**, contact your Anthropic account team before you send real traffic.

That field is how you check that the save worked. With Enterprise Frontier Safeguards (EFS, beta), saving a workspace with your customer-owned bucket, the one in your cloud account that holds Sealed Safety Data, turns Anthropic Human Review off. That can take up to 2 hours. You'll find **Case review by** in the workspace's side panel on the **Workspaces** page of the Claude Console.